Still on Claude Sonnet 4.6, a construction estimating tool runs long takeoff jobs through Claude Models on Google Cloud (Anthropic managed). Its maintainer wants the agent to check its approach with a more capable model mid-job, and she worries that only the newest releases allow it.

The fit is the advisor tool: an executor model does the task, and a higher-intelligence advisor model reads the conversation and supplies a plan or course correction. On this platform it is offered in beta through the Messages API, and the supported list reaches back to 4.6 in both families she uses. For Sonnet, it covers Claude Sonnet 4.6, 5, 5.5 and 5.6. For Opus, it covers Claude Opus 4.6, 4.7, 4.8, 5, 5.5 and 5.6.

Claude Opus 5.6 is a Covered Model, requiring 30-day data retention, also as advisor, unless the organization qualifies to use it with zero data retention.